The **Claude Code** entry in the VS Code Status Bar opens the chat panel, the area where you talk with Claude in the Claude Code extension. It works whether or not a file is open. The Claude icon at the top right of the editor opens the same panel, with one condition: it does so while you have a file open.